**Q: I asked the Claude for Government Analytics API for seven days and got five rows back. Is data being lost, or can I fill the gaps with zeros in my chart?**

Gaps are expected. Each row in the response's `data` array covers one period and one combination of the fields you group by. A day, hour, member, product, or model with no usage has no row at all.

Before you fill in zeros, compare the gap with `data_refreshed_at`, the response field that gives the time the figures run up to. Count a missing row as zero if its period ends at or before that time. With `data_refreshed_at` at `2026-11-07T04:00:00Z`, a missing row for November 6 is a zero, but that rule doesn't yet cover November 7. The Analytics API is in beta.